`blockReadsOutsideWorkingDirectories` is a key that restricts reads outside a session's working directories in Claude Desktop Code sessions, and it also affects approval prompts. While it is on and Claude Code's `sandbox.autoAllowBashIfSandboxed` setting is off, a sandboxed shell command that reads outside the working directories can ask the user for approval before it runs. This holds even in bypass permissions mode. Off is the default for `sandbox.autoAllowBashIfSandboxed`, which lets most sandboxed commands skip the prompt when it is `true`.